**`agent-proxy.service`**

`/etc/systemd/system/agent-proxy.service` is the systemd unit that runs Claude Code's self-hosted Agent Proxy (public beta) on a Linux VM. It runs the proxy as the `agent-proxy` user and group and starts it with the `self-hosted-agent-proxy run` command. Replace the placeholder in `ExecStart` with the full path of the proxy account's own `claude`. Only root and the proxy's account may be able to change the proxy's program, settings and request hooks.

```ini
[Service]
User=agent-proxy
Group=agent-proxy
ExecStart=<the proxy account's claude> self-hosted-agent-proxy run
```